A target list in the Claude Tag API (beta, Claude Enterprise organizations only) holds a Bundle's attachments to Slack channels and workspaces and nothing more. A Bundle is a named set of access such as connectors and repositories. The list's length is poor evidence of how widely the Bundle is attached: attachments to Slack defaults, the organization-wide values set in claude.ai, are omitted, and so are rules that attach a Bundle to channels by name. A list with one entry, or none, leaves both possibilities open.